Claude Code Desktop belongs to the features that require signing in with a claude.ai account, but it is a partial exception to that rule. Gateway routing can be configured in the app or by an administrator. In addition, Claude Desktop on 3P runs the Code tab on its supported cloud providers, on a self-hosted LLM gateway, or on the Claude API with an Anthropic Console API key.